**Can a Claude Code cloud session reach json.schemastore.org?**

In a new cloud environment, a Claude Code cloud session can reach json.schemastore.org, along with www.schemastore.org, json-schema.org, and www.json-schema.org. The access depends on two settings: network access set to **Limited**, and **Allow package managers** checked beneath it. New environments have that box checked already. In the list of default allowed domains, these four hosts appear under the heading "Schema and configuration". The exception is an organization with the unified HIPAA configuration applied, whose reachable domains are covered in separate documentation.